To give Claude instructions that apply to all of your conversations, start from your initials in the lower left corner and open "Settings." What comes next depends on the layout you see. If there is a "Your Claude" page, open it and write under "Instructions." If you have the older Settings layout, open "Account" and write under "Instructions for Claude." Both routes lead to the account-wide feature called Instructions for Claude.